`supersedes_rfq` is the field that the customer-inquiry-intake skill in Claude for Manufacturing tells Claude to set when an incoming request for quotation (RFQ) revises an earlier one. The instruction is to detect the revision and link it instead of creating a duplicate. The skill warns that a revised RFQ which quietly becomes a second inquiry is how a plant ends up quoting the same job twice against different requirements and then sending both quotes.